**The deprecated `filename` field on `claude_project_document_access_failed`**

`filename` is a deprecated field on the `claude_project_document_access_failed` activity, which the Claude Compliance API (`GET /v1/compliance/activities`) records when an attempt to access a document in a Claude project fails. The field is no longer populated. Where the activity has a `claude_project_document_id`, the tagged ID of the document, the name can be resolved through the Compliance API project documents endpoint.